Commuters use a transit trivia game on trains, where tunnels cut connections in the middle of a streamed reply. The game also shows occasional 404 errors on perfectly good connections. It streams over a message thread, the beta Messages API feature that holds the conversation server-side (header `message-threads-2026-08-12`).

The 404s come from timing. The response `id` arrives early, in `message_start`, but you should continue from it only after `message_stop`. A continue request sent sooner can return a 404.

For the tunnels, when a continue stream drops before `message_stop`, send the same continue request again, with the same `previous_message_id` and messages. If that returns a 400 with `thread_already_continued` or `thread_continue_in_flight`, replay: send the full conversation from your own copy in a new request with `"thread": {"type": "create"}`, including `system` and `tools`.